An async Rust service can await a Claude Opus 5.5 response from Amazon Bedrock's `bedrock-mantle` endpoint once the crate is added with `cargo add anthropic --features bedrock`. The request wraps a user turn from `MessageParam::user` in `MessageCreateParams`, with 1024 as the maximum token count. The client that carries it to Claude in Amazon Bedrock is made by `bedrock_mantle::ClientBuilder::from_env()`.

```rust
use anthropic::{
    platforms::bedrock_mantle,
    types::messages::{MessageCreateParams, MessageParam},
};

let client = bedrock_mantle::ClientBuilder::from_env()
    .region("us-east-1")
    .build()?;

let prompt = MessageParam::user("What is a trait object?");
let params = MessageCreateParams::new("anthropic.claude-opus-5-5", [prompt], 1024);
let message = client.messages().create(params).await?;
println!("{}", message.text());
```